`inferenceFoundryBaseUrl`, the Claude Desktop on 3P (third-party) key for a gateway or proxy in front of Azure AI Foundry, takes the same value that Claude Code would be given as `ANTHROPIC_FOUNDRY_BASE_URL`. Setting it does not make the resource name optional. `inferenceFoundryResource`, the key for the Azure AI Foundry resource name, is still required and should name the resource that sits behind the gateway.